Owen, a data engineer, expects a pipeline rewrite on a build server to take around twelve hours. He reaches the server through a jump host that asks for a one-time code, and his home Wi-Fi drops now and then.

He runs the job in a Claude Desktop SSH session, meaning Claude Code runs on the server. Desktop signs it in with his Claude account, and the task waits or stops if that sign-in expires. Since the task needs more than six hours, Desktop has to be able to renew the sign-in along the way. Owen should keep Desktop running and connected, with his computer awake, online and its lid open.

The one-time code is a second problem. For both the server and the jump host, he needs a login that asks for no password, passphrase or code, so that Desktop can reconnect after a network loss.